**Missing end events once a session is archived**

A client that archives a Claude Managed Agents session (beta) and keeps watching the stream for its open dynamic workflow runs to close will see no closing events. Had the session been deleted, no `workflow_run` event would report those endings at all. An accepted archive does record them, away from the stream. Every run that was still open is ended with `result.type: "stopped"`, and listing the session's events reveals the record: `phase_ended` for a phase of the workflow left open, and `workflow_run.status_ended` for each run.